**Whole-host block or a narrow one on write methods: which is better for a Claude Tag block entry?**

Block the entire host whenever that's possible. A narrow block has two drawbacks. It's less dependable, because the service might offer the same action through a method or path that you didn't list. It can also make tools fail, since Agent Proxy decrypts requests to the rest of the host as it does for an allow entry, which breaks client certificates and certificate pinning. In the Claude Tag API (beta, Claude Enterprise organizations only), a new block entry defaults to every port, method and path, so this body for `POST /domains` is enough:

```json
{
  "match": {"hosts": ["api.example.com"]},
  "action": {"type": "block"}
}
```